**Q: Claude says its code can't start a subagent. I'm in Code Mode, and the only thing I customized was making Claude Code ask me before running each piece of code. What's the fix?**

Remove that rule. Code Mode is the experimental Claude Code feature in which Claude writes JavaScript that makes tool calls, and `REPL` is the tool that runs the JavaScript. Approval of each piece of code comes from an `ask` rule for `REPL`, saved in `~/.claude/settings.json`:

```json
{
  "permissions": {
    "ask": ["REPL"]
  }
}
```

When this rule is in place and Claude reports that the code can't start a subagent, delete the `"REPL"` entry from the `ask` list.